A company that sells a contract-drafting tool to large law firms keeps a spreadsheet of which clients have been approved for extra safeguards, and an account manager updates it by hand. The team wants its admin console to show this automatically.

When a platform offers Enterprise Frontier Safeguards (EFS) to its customers, Claude Platform reports each customer's status in two ways. The first is the `programs.efs` field on the customer's user profile, which holds the status and the features the approval covers. The second is the `user_profile.program_status_updated` webhook event, which says that the status might have changed.

The two work together. The event carries no status, so the team subscribes a webhook endpoint, takes `data.user_profile_id` from each event, and retrieves that profile with `GET /v1/user_profiles/{id}` to read `programs.efs`. Some changes send no event, so a scheduled check covers those.